A technical writer using Claude Code to reorganize a docs repository saw a prompt appear with the words `Claude Code will automatically block this request`. He wanted to check with a colleague before answering, but he could see the prompt wouldn't wait forever.

That message belongs to auto mode, the permission mode where a classifier model reviews Claude's actions. After the classifier blocks three actions in a row, Claude Code goes back to prompting, and when the prompt shows this message, he has two minutes to respond. To keep the prompt waiting while he asks his colleague, he presses the Up or Down arrow key. If he does nothing and the two minutes pass, Claude Code blocks the action and Claude keeps working. Approving the prompted action resumes auto mode.